A custom-built Claude Cowork plugin has two distribution options. It can stay private to the organization, or it can be published to a marketplace for others to install. Such a plugin is a folder that a team builds for a workflow not yet available as a plugin, and it can hold skill files, slash commands, subagents, and a manifest of MCP servers.